**Placing a participant's video on a Zoom Layers canvas**

Putting someone's video feed at a chosen spot on the canvas starts with identifying that person. The identifier to pass is the meeting-specific string `participantUUID`; `participantId` is deprecated and should be replaced by it, according to the Zoom plugin's Layers API reference in anthropics/knowledge-work-plugins. The Zoom Layers API method that receives it is `drawParticipant`, which accepts `DrawParticipantOptions` and resolves to a `GeneralMessageResponse`.

```javascript
await zoomSdk.drawParticipant({
  participantUUID: 'uuid-from-getMeetingParticipants',
  x: 40, y: 100,
  width: 580, height: 500,
  zIndex: 1,
  cutout: 'person'
});
```